Several times the tokens, seconds of added latency and lost state are what a handoff to a subagent can cost in a commerce conversation, and response quality often suffers as a result. The cause is that such a conversation runs as one tightly coupled session spanning many intents and turns, while the cart or staged changes, user preferences and history stay with the orchestrator. For these reasons Anthropic's September 2, 2026 commerce agents guide argues against creating one subagent per domain.